A freelance developer on a Pro plan keeps notes on how Claude Code's multi-agent runs are sized. His notes say a medium run means about 15 agents, and lately the runs he starts without choosing a size look smaller than he expected.

Both observations trace back to Claude Code 2.1.271 (September 14, 2026), which changed the sizing of dynamic workflows. On Pro plans, the default dynamic workflow size became small. The same release lowered the medium size guideline from 15 agents to 10.

His notes need two corrections: on his Pro plan the default is small, and the figure for medium is 10 agents. The switch of the default to small was stated for Pro plans specifically. Running `claude --version` shows whether his installation includes this release.